**I like the idea of an AI making calls for me, but I'd hate for it to start dialing on its own the moment I mention a restaurant. Can PlaceCall do that?**

According to PlaceCall's listing in the Claude marketplace, it can't: no call is placed without you confirming that specific number and brief. The confirmation covers both items, the phone number that will be dialed and the brief for that call. It is also given call by call, since the listing says you confirm each one. Mentioning a restaurant in the chat, or receiving a suggested business from PlaceCall, therefore doesn't start a call until you approve the number and the brief.